Before agents can search or fetch on a self-hosted Claude Managed Agents server, the operator checks that the inference provider supports whichever web tools (`web_search`, `web_fetch`) are needed. The operator should also know that session text can then reach the provider's search service and the fetched sites through queries and URLs. The switch itself is `enabled: true` under `web_tools:` in the YAML settings file, followed by applying the change.

```yaml
web_tools:
  enabled: true
```